A tour operator in Brisbane shares reports with a partner in Toronto, and each reads a dollar sign as their own money. The currency and locale rule in Anthropic's Small Business plugin requires an ISO currency code prefix on every amount a skill emits, as in `GBP 1,240`, `AUD 18,400` or `USD 0.50`. A bare `$`, `£` or `€` is never used. The rule gives two reasons: a bare symbol is ambiguous across four dollar currencies, and it renders wrong in a mono column.

Abbreviations keep the code, as in `GBP 43k` and `AUD 1.2m`. Spreadsheet number formats also use the code, so for a business invoicing in pounds this format takes the place of `$#,##0.00`:

```
"GBP "#,##0.00
```

Negative values still appear in red. The tour operator's figures, stored in Australian dollars, carry `AUD` in front.